The grant exchange behind workload authorization grants (WAG), a by-request Claude Managed Agents beta on the Claude API, is carried out by Anthropic. A session calls the MCP server, and Anthropic signs a grant: a short-lived JSON Web Token (JWT) identifying the agent and your organization. Anthropic sends that grant to the MCP server's authorization server, receives an access token, and uses the token to call the MCP server. You do setup once, by adding a `wag` credential to a vault and registering your issuer URL.